# Manual Captions and Live Transcription Compared: Windows Zoom Meeting SDK

One interface, `IClosedCaptionController`, serves two caption features in the Windows Zoom Meeting SDK. According to the captions guide in the Zoom plugin (anthropics/knowledge-work-plugins), the two are separate, and a developer should enable whichever one is needed.

| | Manual closed captions | Live transcription |
|---|---|---|
| Origin of the text | A person assigned by the host types it | Automatic speech-to-text |
| Call that turns it on | `EnableMeetingManualCaption(true)`, after `EnableCaptions(true)` | `StartLiveTranscription()` |
| Listener method | `onClosedCaptionMsgReceived()` | `onLiveTranscriptionMsgInfoReceived()` for translated messages |

**Where they differ in output.** Live transcription has its own enum of operation types, `SDKLiveTranscriptionOperationType`. Its values all begin with `SDK_LiveTranscription_OperationType_`. `Add` signals new text, `Update` signals updated text, `Delete` signals deleted text, and `Complete` signals a finished sentence. The enum also holds `None`, which equals 0, and `NotSupported`.

**What the controller requires.** Host privileges are needed for most operations that enable or disable something, the guide warns.

**How translation is chosen.** Both features support multi-language translation when it is enabled. `SetTranslationLanguage()` takes a numeric language ID, and the value -1 disables translation, so that closed captions are received untranslated. To learn which languages a given meeting supports, an application calls `GetAvailableTranslationLanguageList()` for translation languages and `GetAvailableSpokenLanguageList()` for spoken ones. Together they provide the meeting's full list.